Among the tools of the MotherDuck integration in the Claude marketplace are `list_databases`, `list_shares`, `list_tables`, `list_columns` and `search_catalog`. These are the first five entries in the tool list on its listing page. The integration that provides them connects AI assistants to a user's MotherDuck data warehouse.